The `Authorization` header carries the API key in the Claude API reference's example for List RBAC Groups, a beta organization endpoint that Claude Enterprise organizations alone can use. The key is read from the environment variable `ANTHROPIC_API_KEY` and sent as a Bearer token, alongside an `anthropic-version` header of `2026-10-21`:

```bash
curl https://api.anthropic.com/v1/organizations/rbac_groups \
    -H 'anthropic-version: 2026-10-21' \
    -H "Authorization: Bearer $ANTHROPIC_API_KEY"
```